Years ago, Rafael exported `COMPOSE_FILE` in his shell profile for another project. Now he is adding an outbound proxy to the agent server behind his dog-walking scheduler, and his `.env` edit to that variable seems to be ignored.

Docker Compose lets a shell `COMPOSE_FILE` variable override the one in `.env`. When you turn on the egress gateway (`cma-egress`) of self-hosted Claude Managed Agents, unset the shell's variable so that this `.env` line takes effect:

```bash
COMPOSE_FILE=docker-compose.yml:docker-compose.egress.yml
```

Two related details matter. Any additional Compose file that Rafael uses has to be added to that same line. He also shouldn't write an `egress` section in `compose.config.yaml`. The allowed hosts go in `.env` as `CMA_EGRESS__ALLOWED_HOSTNAMES`, and `docker-compose.egress.yml` already sets the server's other `egress` settings. Then `docker compose up --build -d` starts the stack.